`datasets/json_mode_dataset.jsonl` is the sample "JSON Mode" dataset that comes with the August 2024 Claude Cookbook tutorial on finetuning Claude 3 Haiku on Amazon Bedrock. Its examples teach a model to respond to all questions with JSON. The tutorial loads it line by line in Python and prints the first example:

```python
import json

sample_dataset = []
dataset_path = "datasets/json_mode_dataset.jsonl"
with open(dataset_path) as f:
    for line in f:
        sample_dataset.append(json.loads(line))
print(json.dumps(sample_dataset[0], indent=2))
```